How can Ruby code check whether two Claude API calls came back with identical data? With the Anthropic Ruby SDK, an ordinary comparison of the two response objects answers the question: the result is true when the values match. Parameter objects are compared by their values in the same way. This is called structural equality, and the operator that applies it is `==`.

```ruby
anthropic = Anthropic::Client.new
a = anthropic.messages.batches.list(limit: 20).data[0]
b = anthropic.messages.batches.list(limit: 20).data[0]

puts(a == b) # true if both calls returned the same values
```